An administrator, Beatriz, has turned on the Claude Code sandbox for her engineers. One of them clones from GitLab over SSH, approves prompts manually, and asks what he must change to get his finished work pushed from the terminal.

He is using `/ship`, the Claude Code command that can commit a change, push the branch, and open a pull request before reviewing it. With the sandbox on, `/ship` in a terminal has requirements that differ by host:

- **GitHub** (Claude Code v2.1.333 or later): use an HTTPS remote.
- **GitLab, Bitbucket, and Azure DevOps** (v2.1.348 or later): use both auto mode, the permission mode for unattended work, and an HTTPS remote.

The engineer needs an HTTPS remote and auto mode. On GitLab, Bitbucket, and Azure DevOps, an admin's locked domain list can also stop the push, so Beatriz should check hers if the push fails.